Before every release of a camera-gear comparison site, a smoke test starts the agent, asks a dummy question and waits for a lookup, just to learn whether the approved-sites list was typed correctly. Malformed entries surface earlier than that. Claude Managed Agents validates `allowed_domains` and `blocked_domains` for `web_search` and `web_fetch` when the configuration is submitted: on agent create, on agent update, and on session create or update requests that supply `tools`. A list that breaks the rules, for example with `https://example.com` or `*.example.com` where a plain hostname is required, returns a 400 `invalid_request_error`.

The release pipeline can catch that response at the create or update step. One later check remains: a session re-checks the configuration when it first initializes the tool, and if a previously accepted setting is no longer valid, it emits `session.error` and goes `idle` without retrying.